The Admin API member sign-out request (`POST /v1/organizations/users/{user_id}/sign_out`, beta, Claude Enterprise) doesn't stop Claude Code cloud sessions. Sessions on Anthropic's infrastructure or in a self-hosted environment keep running, although work in progress when you send the request, or starting soon after, can fail. The person's routines that run on a schedule or on GitHub events keep starting new sessions. The **Sign out everywhere** action in claude.ai leaves these running as well.